**If my API calls come back with 429s, that drags down the uptime on the Claude status page, right?**

No. In the request-based uptime calculation that Anthropic announced for the Claude status page on December 11, 2026, client errors, meaning 4xx status codes, are excluded, and 429 is explicitly one of them. What counts as a failure is a server error, and Anthropic specifically includes 529 among those. Since this measure is the share of requests that succeed in each five-minute window, a 529 lowers the figure, while a 429 or any other 4xx response is left out of the calculation.